**Meeting minutes: document assistant built on Claude Mythos 5.1**

*Attendees:* the product lead and two engineers of an organization verified for Claude Mythos 5.1.

**1. Manual size.** The manuals total 400k words. The 1M-token context window holds about 555k words, or 2.5M Unicode characters, on the current tokenizer introduced with Claude Opus 4.7, so they fit. One engineer quoted 750k words per 1M tokens, and the group noted that this figure belongs to models before Claude Opus 4.7.

**2. Diagrams.** Claude Mythos 5.1 accepts images alongside text and answers in text. Users may upload diagrams, and no generated pictures will be promised.

**3. Recent material.** The training data cutoff is June 2026. The reliable knowledge cutoff, meaning the date through which knowledge is most extensive and reliable, is also June 2026, as on Claude Fable 5.2 and Claude Haiku 5.5. Claude Opus 5.6 and Claude Sonnet 5.6 extend to October 2026. Agreed: later product changes go into the prompt.

**4. Prompt caching.** The manuals will be cached and reused. Writes exceed the $10 per million tokens (MTok) base input price: $12.50 / MTok for the 5-minute write and $20 / MTok for the 1-hour write. Reads cost $0.25 / MTok, which is 2.5% of base input. The cost sheet needs a read rate per model: 2.5% also for Claude Fable 5.1, Fable 5.2 and Mythos 5.2, 5% for Claude Opus 5.6, Opus 5.5, Sonnet 5.6 and Sonnet 5.5, and 10% for others.

**5. Thinking.** A proposal to cap thinking with `budget_tokens` was withdrawn, since that manual extended thinking mode is for earlier models. On Claude Mythos 5.1, adaptive thinking is always on, the model decides how much to think, and the team will steer it through the effort parameter.